**Decision Guide: When S&P - Deterministic Retrieval Fits**

A team weighing the S&P - Deterministic Retrieval plugin in the Claude marketplace can test its situation against what the plugin's listing says. The listing sits at claude.com/marketplace/plugins/s-p-global and carries the tagline "Deterministic access to S&P Global data".

*Does the system already know what it is looking for?* The plugin supplies structured, API-driven access to S&P Global data, and it is meant for LLMs and agent-based systems that know exactly what they need. A yes matches the stated audience.

*Can the request be put as a structured query?* Retrieval runs on defined parameters and structured queries. The listing says that this approach returns results that are fast, predictable and cited.

*Does the team want to direct the process itself?* According to the listing, orchestration, tool selection and execution all remain fully under the customer's control.

*What kind of work is it?* The listing calls the plugin ideal for multi-entity comparisons, transcript intelligence, financial analysis and company-specific research.

*Is flexible access needed as well?* Teams that need both structured and flexible data access can use S&P - Deterministic Retrieval alongside S&P Global - Adaptive Retrieval. Choosing the deterministic plugin for well-defined requests therefore leaves room to run the adaptive one next to it.